A spreadsheet-analysis service written in Python handles finished answers and tool requests, but it has no branch for jobs that come back half done. Its developer wants one reusable piece of code to cover them.

The service uses code execution, a server-side tool on the Claude API. When the API's server-side sampling loop hits its iteration limit, the response has `stop_reason: "pause_turn"`. This block goes right after every request, before other `stop_reason` checks:

```python
for _ in range(5):  # cap the resumes
    if response.stop_reason != "pause_turn":
        break
    messages.append({"role": "assistant", "content": response.content})
    # once a response has a container, also pass container=<last container.id>
    response = client.messages.create(
        model="claude-opus-5-6", max_tokens=16000, messages=messages, tools=tools
    )
if response.stop_reason == "pause_turn":
    raise RuntimeError("giving up: turn still paused after 5 resumes")
```

Each pass appends the paused response and resends it, so the server resumes. The `RuntimeError` fires only when the turn is still paused after five resumes, so later checks never see a paused response.